**Who should hold the Safety Cases permissions?**

*New admin on Claude Platform on AWS. Each project lead has asked to review the flagged messages from their own project's workspace. Can I hand that out per lead?*

Not with per-workspace limits. The Safety Cases API, used to review messages that automated safety monitoring flagged, is governed by account-scoped IAM actions: `RevealAccountComplianceReviewCases`, `RevealAccountComplianceReviewNotices`, `RevealAccountComplianceReviewItem`, and `RespondToAccountComplianceReviewCase`. They are granted with `Resource: "*"`, and there is no way to narrow them to the cases of a single workspace or a single region.

A lead who received them would have reach beyond their own project. Reserve the actions for principals you would trust with every Safety Case and flagged message in the organization.